What happens to the tools that a toolset never mentions? With the beta MCP connector in the Claude Messages API, the answer separates two patterns for a Model Context Protocol (MCP) server's `mcp_toolset`. If the toolset contains `"default_config": {"enabled": false}`, unmentioned tools are off, and the wanted ones are marked `"enabled": true` under `configs`. That pattern is an allowlist. If `default_config` is left out, unmentioned tools stay on, and the unwanted ones are marked `"enabled": false` under `configs`. That pattern is a denylist.